Double-counting PayPal transactions is a risk during reconciliation (Step 3) in the month-end-prep skill of Anthropic's small-business plugin. The skill's safeguard is a check that comes ahead of any matching: Claude looks at the QuickBooks deposit lines for "PayPal" in the account or memo. The risk arises when those transactions are in the QuickBooks register already, which is the case for users who have turned on the PayPal-QuickBooks auto-sync.